**Null entries in inline tables**

Dropping a null entry from an inline table loses data that toml 0.10.2's Python encoder keeps, and the scratch TypeScript port did drop such entries silently. The proposed rule says null entries inside inline tables must always be written out. It treats the remaining text difference separately: `null` arriving at `dump_value` or `dump_inline_table` prints as `"null"` while Python prints `"None"`, and that mismatch would be accepted and normalized in parity comparison. Both points form Amendment 7, an extension of the None→null rule, in the run1-toml difference report of Anthropic's code-migration-kit-with-claude-code repository.